As of July 2025, an MCP server that answered a request with 401 Unauthorized was obliged by the Model Context Protocol spec to point to its OAuth 2.0 protected resource metadata through the HTTP WWW-Authenticate header. RFC 9728 was less strict about that header, which left room for MCP to ease the requirement and remain compliant. The proposal that made this case, dated 2025-07-16, was SEP-985. It has since been finalized as a historical record, so later protocol changes are found in the current specification and its changelog.